The "send gate" is a closing note that the `/demand-draft` skill in Anthropic's litigation-legal plugin appends to the in-chat draft of a demand letter and to any internal preview. It is addressed to the reviewer, set apart from the body, and stripped before the letter goes out. It opens, "This is a draft demand letter for attorney review, not a letter ready to send," and says that a licensed attorney reviews, edits, and takes professional responsibility before sending.